Sofia's consultancy has built an in-house server that forwards model requests, and she is writing the first device profile so that colleagues' desktop apps use it with an approved list of models.

Claude Desktop's baseline managed configuration, listed under v1.3036.0 (2026-04-16), included the keys she needs. `inferenceProvider` is an enum that selects the inference provider, the service that runs the model. Her in-house server is a gateway, so two strings apply: `inferenceGatewayBaseUrl` holds the gateway base URL and `inferenceGatewayApiKey` holds the gateway API key.

`inferenceModels` carries the model list as an array whose entries can be strings or objects. `deploymentOrganizationUuid` is a string holding the organization UUID.

These five are MDM key names, meant for plist or registry deployment. Sofia sets the provider, adds the gateway's address and key, lists the models and enters the organization UUID.